**If I redact `X-Api-Key` in the self-hosted Agent Proxy, won't the server get a dummy value and reject my calls?**

No. `SELF_HOSTED_AGENT_PROXY_REDACT_HEADERS` changes only the check that the proxy sends to Anthropic. In that check, every header you list appears with `redacted-by-agent-proxy` as its value. The destination host receives the real value, and so does your request hook, the optional executable that can block or answer a request before Anthropic checks it.

Two limits apply. GitHub traffic that the proxy relays is not covered by this setting. And when the request goes to one of Anthropic's own hosts, the real value still arrives at Anthropic or at the provider that serves the site.